# How to Authorize a User Inside a Zoom App

These steps use the Zoom Apps SDK (`@zoom/appssdk`) as described in the API reference of the Zoom plugin for Claude.

**1. Configure the SDK.** Nothing else comes before `zoomSdk.config(options)`, which initializes the SDK and declares capabilities. The options carry a `capabilities` array and a `version` such as `'0.16'`, and the response contains `runningContext`, `clientVersion` and `unsupportedApis`.

**2. Read the user's state.** Call `getUserContext()` and look at `status`, which is `'authorized'`, `'authenticated'` or `'unauthenticated'`. The same object carries `screenName`, `participantId` and `role`; the role is one of `'host'`, `'coHost'`, `'attendee'` or `'panelist'`.

```javascript
const user = await zoomSdk.getUserContext();
// { screenName, role, participantId, status }
```

**3. Choose an authorization call.** The Authorization category has two methods. `promptAuthorize()` takes no arguments and prompts guest or authenticated users to authorize. `authorize(options)` triggers In-Client OAuth, an OAuth flow with no browser redirect, and takes a `codeChallenge` and a `state`.

```javascript
await zoomSdk.promptAuthorize();

await zoomSdk.authorize({ codeChallenge: '...', state: '...' });
// onAuthorized event fires with { code, state }
```

**4. Take the result from the event.** After `authorize`, the `code` and `state` arrive with the `onAuthorized` event.

**5. Update the interface if needed.** Three UI methods are available. `showNotification` takes a title, a message and a type, `expandApp` takes the action `'expand'` or `'collapse'`, and `openUrl` takes a `url`.

```javascript
await zoomSdk.showNotification({ title: 'Alert', message: 'Something happened!', type: 'info' });
await zoomSdk.expandApp({ action: 'expand' }); // or 'collapse'
await zoomSdk.openUrl({ url: 'https://example.com' });
```